**Q: What exactly is a "bundle" in Claude Tag? And where do I add a connector that isn't available yet?**

A bundle is the set of connectors, domains, repositories, plugins, and instructions that Claude uses in the Slack workspaces and channels the bundle applies to. It is how an admin groups the access Claude gets in those places.

New items are added in the Claude Tag admin settings at `claude.ai/admin-settings/claude-tag`. The Claude's connectors tab and the Skills and plugins tab are where you add a new connector, plugin, or skill. Most controls in these admin settings need the Owner role or, on the Enterprise plan, the Claude Tag Admin permission.